**Someone warned me to hold off on linking if "another Anthropic organization uses the account." What would that even look like? I thought we had just one.**

Two examples are worth checking. The organization behind Claude Models on Google Cloud (Anthropic managed) counts as another Anthropic organization, and so does the one behind Claude Platform on AWS. If your company uses either offering, find out whether its organization uses the cloud account that you intend to link. Those two are examples, so any other Anthropic organization of yours that uses the account counts as well. When one does, contact your Anthropic account team before you link the account in the Verification Portal.